The outreach-composer skill in Anthropic's Small Business plugin includes a sample warning for batches in which some contacts are inferred rather than verified. Using made-up company names, it reads:

```
⚠ 3 of 12 contacts are inferred, not verified: Corwin & Bay, Delta Park, Sunfield.
  Recommend confirming those addresses first — bounces at volume hurt your
  sending domain for months, including your customer mail.
```

The warning names the affected companies, recommends confirming their email addresses before sending, and gives the owner the reason.